**The OneSignal MCP server in the OneSignal plugin**

The OneSignal MCP server is bundled with the OneSignal plugin for Claude Code, alongside the plugin's three skills. It lets Claude do three things directly: look up users, check delivery stats and send test messages. The first time Claude uses the server, the user signs in once through the browser.